**Q: I run two agents in one process with the Claude Agent SDK and want different telemetry settings for each. I've passed `env` in Python before. Does TypeScript behave identically?**

Per-call options are the right tool for that case, but the two languages differ. You set the variables in `ClaudeAgentOptions.env` (Python) or `options.env` (TypeScript). Python merges `env` on top of the inherited environment. TypeScript replaces the inherited environment entirely, so spread `process.env` into the object to keep `PATH`, `ANTHROPIC_API_KEY`, and other variables.

```python
options = ClaudeAgentOptions(env={
    "CLAUDE_CODE_ENABLE_TELEMETRY": "1",
    "OTEL_METRICS_EXPORTER": "otlp",
})
```

```typescript
const options = {
  env: {
    ...process.env,
    CLAUDE_CODE_ENABLE_TELEMETRY: "1",
    OTEL_METRICS_EXPORTER: "otlp",
  },
};
```